`icon` is a string setting on a `managedMcpServers` entry in Claude Desktop on 3P that supplies the image shown for that connector. It takes a PNG or JPEG as a base64 data: URI of at most 4,096 characters, and a PNG of 48 by 48 pixels or smaller works well. Keep icons small, because Windows Group Policy holds the whole `managedMcpServers` list in one value of at most 65,535 characters.

```json
"icon": "data:image/png;base64,<base64 image data>"
```